**Sample observation log for an expense-report Agent Skill, with the edit each entry suggests**

An Agent Skill on Claude Platform is a `SKILL.md` instruction file with `name` and `description` metadata, often bundled with extra files and scripts. Revisions should follow from what Claude is seen doing with the Skill rather than from the author's assumptions. The hypothetical log below shows how notes turn into edits.

| Note from the session | Possible cause | Edit to try |
|---|---|---|
| The Skill did not activate for "total these receipts" | Claude consults `name` and `description` when deciding whether to trigger a Skill, which makes them particularly critical | Rewrite them to say what the Skill does and when to use it |
| Files were opened in a surprising order | The structure might be less intuitive than the author believed | Reorganize the files |
| `reference/categories.md` was opened again and again | That content may belong up front | Consider moving it into `SKILL.md` |
| A pointer to `reference/limits.md` was not followed | A missed connection | Make the link more explicit or prominent |
| `reference/history.md` was never opened | Ignored content, either poorly signaled in the main instructions or unnecessary | Signal it better or drop it |
| `total.py` was read when it should have been executed | The instruction left the intent unclear | Change the verb |

The last row comes down to wording. An instruction such as "Run `analyze_form.py` to extract fields" asks for execution. One such as "See `analyze_form.py` for the field extraction algorithm" asks Claude to read the script as reference, a treatment meant for complex logic.

Entries in the middle column are possibilities, not diagnoses. An unopened file, for instance, has two candidate explanations, so the author should apply one edit and observe again.